Prompt caching is a billing change for repeated input on the Claude API, not a way to send less. With caching enabled, an agentic task still submits its full conversation on each turn, including the system prompt, tool definitions and earlier turns. The portion that is already cached is charged at the cache-read rate of the model in use instead of the base input rate. That rate is a small fraction of base input, and the fraction varies by model.